# On-call runbook: memory store mount errors on a self-hosted worker

Use this runbook for Claude Managed Agents (beta) sessions on a `self_hosted` environment that attach memory stores through the SDK's `EnvironmentWorker` (Python, TypeScript or Go). The worker is the process on your infrastructure that claims work items and mounts each store under `/mnt/memory`.

**1. Confirm the pattern.** The session is `idle`, its stop reason is `requires_action`, no error event exists, and a worker claimed the item shortly before. This combination indicates that the worker failed the item on a mount error.

**2. Match the worker's log line.**

- `something already exists at the memory store's path`: a worker that was killed left its directory behind. Delete the directory named in the log. Any edits in it that had not synced are lost when you do.
- `cannot create the memory store's folder` with `the worker host must make this mount path writable`: the worker's user is unable to create directories under `/mnt/memory`. Run the command below, substituting the real user.
- `the work item carried no sessions token` (Go: `ErrSessionMemoryNoToken`): the worker never received the per-session `secret`. Your spawn script may have dropped it, or your organization may not have memory on self-hosted enabled. Pass `ANTHROPIC_WORK_SECRET` into the sandbox. If the line still appears on an in-process worker, one that polls and runs in a single process, contact support.

```bash
mkdir -p /mnt/memory && chown <worker-user> /mnt/memory
```

**3. Retry.** Once the host is fixed, send `user.interrupt` to the session. The work returns to the queue, and whichever claim comes next retries the mount.